A plant manager who set up the Claude for Manufacturing plugin last spring has opened a second site and does not want to start from a blank page.

The `onboarding` skill's workflow begins by finding the existing plant setup. From the task's own folder, and never by changing directory into the plugin, Claude runs:

```
python3 -I <this skill's folder>/../../shared/scripts/plant_setup.py find
```

Claude then does the `setup_page_first` step that the script gives, and reads any existing profile at `profile_path` and any saved rates at `rates_path`. A reconfigure starts from those two, so when the manager says "we added a plant," onboarding builds on the profile and rates already recorded instead of beginning empty.